An `allowed_hosts` list with no hosts in it leaves the web tools of Claude Managed Agents with nothing to return when the environment uses `limited` networking. `web_fetch` returns no page, and `web_search` returns no search result. This follows from the list applying to both tools under `limited` networking, even though they run on Anthropic's servers. Environments that are self-hosted or use `unrestricted` networking do not limit the two tools in this way.